**We're planning an agent that might work on its own for several days. Which Claude model is meant for that, and what does it cost?**

Look at Claude Fable 5.1. Anthropic calls it "Next generation intelligence for long-running agents" and names multi-day autonomous projects and expert-level work for frontier research as the jobs it suits.

On the Claude Platform, prices are quoted per MTok, meaning per million tokens. Fable 5.1 costs $10 / MTok for input and $50 / MTok for output. With prompt caching, a cache read is $0.25 / MTok and a cache write is $12.50 / MTok; those caching figures apply to a 5-minute TTL (time to live).